**How Zoom Contact Center granular scopes are built**

The Zoom plugin, a Claude plugin for planning, building and debugging Zoom integrations, lives at `partner-built/zoom-plugin` in Anthropic's knowledge-work-plugins GitHub repository. Among its files is `skills/oauth/references/granular-scopes.md`, a set of tables pairing each Zoom API endpoint with the granular OAuth scope it uses. A scope is the permission string that an app requests through OAuth.

In seven Contact Center groups (Agent Statuses, Asset Library, Call Control, Campaigns, Dispositions, Engagements and Flows), every scope follows one shape:

```
contact_center:<action>:<resource>:admin
```

The action is always one of read, write, update or delete.

Agent Statuses shows the shape plainly. Its resource is `system_status`, and each operation maps to one action:

```
contact_center:read:system_status:admin     # Get a system status
contact_center:write:system_status:admin    # Create a system status
contact_center:update:system_status:admin   # Update a system status
contact_center:delete:system_status:admin   # Delete a system status
```

Listing takes a different resource name. The reference gives "List system statuses" as `contact_center:read:list_system_statues:admin`, with the word spelled "statues" and not "statuses".

Dispositions repeat the four-action layout twice over. A single disposition uses the `disposition` resource, and a disposition set uses `disposition_set`. For each, read gets one record, write creates one, and update and delete do what their names say, so updating a set needs `contact_center:update:disposition_set:admin`. As with system statuses, listing has its own scopes: `contact_center:read:list_dispositions:admin` for dispositions and `contact_center:read:list_disposition_sets:admin` for sets.